Three hundred hiking trails need fresh descriptions for an outdoor-guide website, followed by one regional summary. The developer's plan was a hand-built script that launches an agent per trail, tracks which have finished and stitches the text together. Each new kind of bulk job would need another such script.

Dynamic workflows in Claude Managed Agents shift that authoring to the agent. A dynamic workflow is a program that the agent writes itself; the program runs many agents in the background and combines their results. For the trail job, the session's agent can write a workflow that spreads the trails across agents and merges what they return. The feature belongs to multiagent orchestration, which lets a session's agent hand work to other agents as subagents or in workflows.